# Troubleshooting Claude Tag around private, guest and shared channels

These entries cover Claude Tag, where Claude takes part in a team's channels as `@Claude`. Several of the symptoms are intended behavior.

**Claude is not in my private channel.**
Claude has to be a member. Run `/invite @Claude` in that channel to add it.

**From a DM, Claude acts as though our private channel is not there.**
This is by design. From any DM or any other channel, Claude behaves as if the private channel, its tools and its memory do not exist. Move the request into the private channel itself, where only members can have Claude read or act.

**Something we taught Claude in the private channel is unknown in another channel.**
Claude saves what it learns in a private channel to that channel's own notes. It never writes this to workspace notes, the notes it saves in public channels. The rule exists so that confidential context cannot surface in someone else's channel.

**Claude does not answer in a channel that has guests, or in one shared with another company.**
Check with your admin. Whether Claude answers in either kind of channel is an admin setting.

**Claude answers in our shared channel but will not look elsewhere in the workspace.**
That is the expected limit. In a guest channel or a channel shared with another company, Claude keeps to that channel even when it is allowed to answer, and it does not search the rest of the workspace from there.